The ClickHouse connector for Claude, which links Claude to ClickHouse Cloud databases, includes monitoring of service backups among its capabilities. A user checks on the backups of ClickHouse Cloud services through natural conversation with Claude. Three of the tools shown on the connector's Claude marketplace listing deal with backups:

```
list_service_backups
get_service_backup_details
get_service_backup_configuration
```